**Worked case: a nightly summarizer on a rented server**

A small team runs a nightly script that sends support tickets to Claude through the Messages API and saves the summaries. The script runs on a rented server. The team also pulls organization reports from the Admin API, and it already has an Admin API key for that job. Which credential should the summarizer use?

**Question 1: Can it use short-lived tokens?** Workload Identity Federation (WIF) lets code in CI, on a server, or in a cluster call the Claude API with short-lived tokens. It works only where an identity provider gives the workload a signed token saying what it is. The team checks, and this host issues no such token. WIF is ruled out, and a host without a signed identity token calls for a Developer API key.

**Question 2: Can it reuse the key that the team already has?** No. An Admin API key can't call Claude. Claude Platform has two kinds of API key. Both are secrets that you create and send with each request, but they work with different APIs:

* A **Developer API key** works with the APIs that call Claude, such as Messages, Files, and Managed Agents.
* An **Admin API key** works with the APIs that manage and report on an organization, such as the Admin API and the Compliance API.

**Result.** The team creates a Developer API key for the summarizer and keeps the Admin API key for the reporting job. If the script later moves to a host that does issue signed workload tokens, WIF becomes an option.